**Thinking, adaptive thinking and thinking titles**

Thinking (`thinking` on `/v1/messages`) and adaptive thinking in the Claude Messages API are eligible for both HIPAA readiness and zero data retention (Legacy ZDR and the beta Enterprise Frontier Safeguards ZDR). Thinking titles, requested with `display: "titles"`, differ: they are ZDR eligible but not HIPAA eligible. When a HIPAA-enabled organization sends the `thinking-display-titles-2026-12-01` beta header, the request returns a 400 error.